A junior commercial lawyer is reviewing a customer-support platform agreement, and one renewal clause matches a term her team has said it will refuse in every deal. She wonders how that finding gets to the right place. In the commercial-legal plugin of Anthropic's claude-for-legal repository, the saas-msa-review skill runs SaaS-specific checks on terms such as auto-renewal, price escalation, data exit, SLAs and subprocessors. If any of those checks hits the team's "never accept" list or its escalation-trigger list, the escalation-flagger skill routes it. Both lists are kept in the team's practice profile at `~/.claude/plugins/config/claude-for-legal/commercial-legal/CLAUDE.md`, so the team's own recorded positions decide what gets escalated.